**Q: We set a version on our `anthropic_beta_deployment` a while ago. My understanding is that if I delete the `version` line, Terraform will move the deployment to the newest agent version. Correct?**

No. Removing `agent.agent.version` keeps whatever version the deployment currently has. In the Anthropic Terraform provider, this attribute is a Number that sets the agent version to deploy. When it is omitted, the deployment pins the latest version at two moments only: when the deployment is created, and when the agent's `id` changes. Deleting the line from an existing deployment is neither of those events, so the current version stays in place. To have the deployment follow new versions, set `version` to the agent's `version`.